Claude behaves differently in two Slack channels at a small newspaper, and the operations editor cannot tell whether someone changed one channel or whether a broader setting is reaching down into it.

He can trace this with the `anthropic_beta_claude_tag_slack_channels` data source in the Anthropic Terraform provider (public beta). Claude Tag settings can be set at several settings levels, such as a channel or a workspace. Each item has a read-only `sources` block that reports, per setting, the level its value comes from. The block has six members: `enabled`, `environment_id`, `guest_policy`, `instructions`, `model` and `reply_mode`.

Setting `include_inherited` to `true` makes `settings` show what applies in each channel once the levels above it are taken into account, and every `sources` member then names the originating level.

```hcl
data "anthropic_beta_claude_tag_slack_channels" "newsroom" {
  slack_workspace_id = "T0123ABCD"
  include_inherited  = true
}
```